**What the generator has to yield**

Fen is moving a recipe-planning bot from one-off prompts to a running conversation in TypeScript. Her first attempt at a generator yields bare strings, and she is unsure what Claude's SDK expects in their place.

For streaming input, which sends several messages to one open session, the TypeScript Claude Agent SDK takes a generator that yields `SDKUserMessage` objects. The type comes from the package `@anthropic-ai/claude-agent-sdk`. A text message has `type` set to `"user"`, a `message` object with `role: "user"` and the text in `content`, and `parent_tool_use_id` set to `null`:

```typescript
import { type SDKUserMessage } from "@anthropic-ai/claude-agent-sdk";

async function* messages(): AsyncGenerator<SDKUserMessage> {
  yield {
    type: "user",
    message: {
      role: "user",
      content: "Suggest a dinner that uses leftover rice.",
    },
    parent_tool_use_id: null,
  };
}
```

She then passes the generator as the prompt with `query({ prompt: messages() })`.